**Decision guide: what to hand to Claude Cowork first**

This guide follows advice that Austin Lau, growth marketing lead at Anthropic, published on June 3, 2026. Claude Cowork is the workspace in the Claude desktop app for delegating tasks to Claude, and chat is the conversational interface where a user brings a question and gets an answer.

**Where will the output end up?** If the result is a thought in your head, Lau's rule says to use chat. If the result is something you'll hand to someone else, use Claude Cowork. He does not regard chat as the "old" thing, and he still relies on it extensively to talk through a positioning problem, to pressure-test an idea before committing to it, and to ask random questions.

**Do you know the task well?** A first Claude Cowork task should be real work that you are familiar with. Lau's argument is that you already know what "good" looks like for it, and you will see right away where Claude is strong and where it needs your context.

**Does it come around every week?** Lau ends his advice by telling readers to choose a single repetitive weekly task, run it through Claude Cowork and look at what comes back. Some awkwardness on the first few tasks is possible, he notes, but a few tries move people from "how do I use this" to "what do I hand it next."

**Still no candidate?** Ask Claude. According to Lau, Claude has memory and can search your past conversations, so it can be asked which tasks you do most often and which of them to try in Claude Cowork.